**`%LOCALAPPDATA%\Temp` in srt on Windows**

`%LOCALAPPDATA%\Temp` is left ungranted but not closed by the Windows (alpha) profile read grant of Anthropic Sandbox Runtime (srt). Nothing in it is readable through the grant. It is not denied, however, because sessions stage directories of their own there, and the library does so for its trust bundle. A session may grant a directory inside it with `filesystem.allowRead` or `allowWrite` as usual. Only a grant of the temporary directory itself, or of a directory above it, is refused, since that would cover everything in it.